Chats and projects are where Inference hooks file checks (beta, Claude Enterprise) send upload details to an AI security server. Other products and screens aren't checked, or aren't always checked:

- Claude Code
- Cowork
- Cloud sessions, including a chat that continues as one
- The new version of projects
- The Files API
- Claude Tag
- Claude in Chrome

Project documents that Claude Code or Cowork writes on a member's computer, while signed in with the member's account, are a separate case and are covered.